**Q: Can I keep a Claude Code process idling on standby and decide later which session it belongs to? I'm on the TypeScript Agent SDK.**

You can, with `prewarm()` from `@anthropic-ai/claude-agent-sdk`. It launches a Claude Code process as a spare, meaning a process that isn't yet tied to any session. When you know which session it should serve, you bind it by calling `claim()` on the `SpareProcess` you received. The function is alpha, and it requires TypeScript Agent SDK v0.3.282 or later.

```typescript
import { prewarm } from "@anthropic-ai/claude-agent-sdk";

const spare = await prewarm({ options: { maxTurns: 3 } });

const claimedQuery = spare.claim({
  prompt: "What files are here?",
  options: { cwd: "/path/to/project" },
});
```

A claim can be refused, so attach a handler with `spare.claimed.catch(...)` and wrap the iteration of `claimedQuery` in `try`/`catch`.